Campaign and ad results from ChatGPT Ads, X, Pinterest, Reddit, Microsoft Advertising, TikTok, LinkedIn, Google Ads and Meta can be read in Claude when they come from ad accounts that the user owns and has connected. Website traffic can be read alongside them from Search Console and Google Analytics 4. The Claude plugin that reads both sets of data is Hermoso Ads Reporting, made by Hermoso AI.